Fallback downgrade and mode crossover are two option-interaction patterns checked by the Configuration Interaction Audit in the Claude Security plugin for Claude Code. A fallback downgrade is a strict option paired with a compat or legacy option whose code path skips the strict check. Mode crossover describes debug, test or maintenance options that weaken enforcement when they are combined with normal serving options.